**Q: I can just put `"type": "http"` in my Claude Desktop config to test a local MCP app, right?**

Not according to version 0.1.0 of the `build-mcp-app` skill in Anthropic's `mcp-server-dev` plugin. It says current Claude Desktop builds still require the `command`/`args` config shape and have no native `"type": "http"`. Wrap the local HTTP server with `mcp-remote` instead:

```json
{
  "mcpServers": {
    "my-server": {
      "command": "npx",
      "args": ["-y", "mcp-remote", "http://localhost:3000/mcp",
               "--allow-http", "--transport", "http-only"]
    }
  }
}
```

Keep the `--transport http-only` pair of arguments. The skill forces that transport so the SSE probe doesn't swallow widget-capability negotiation, which matters for an MCP app, a server that also serves inline UI widgets.